Prompt edits proposed for an app that is moving to a newer Claude model need to reflect what differs in that model, namely any breaking changes and any shifts in behavior. A developer tuning prompts against a fixed eval for this purpose should bring migration guidance for the target model into the work, alongside the usual loop of scoring and revising. This case, hill-climbing for a model migration, is one that `/claude-api hillclimb` singles out at its first step.